`Postgres <version> is below the supported floor` is a line the Claude apps gateway logs when its database runs a PostgreSQL version older than that gateway version supports. The gateway keeps running after it logs this. Upgrading the database resolves it. If the database is on PostgreSQL 11, 12, or 13, upgrading the gateway so that it meets the PostgreSQL requirement is an alternative.